**Found a misleading sentence in my `lookup_order` tool description, with conversations still in flight on Claude Sonnet 5.5. I'm not on the inline tools beta. Just patch the string?**

Patching it in place would invalidate earlier reasoning in those conversations. Sonnet 5.5 uses preserved thinking on the Claude API, which checks replayed `thinking` blocks against the tools as they were originally sent, and a rebuilt description or schema under the same name counts as an edit.

Without the `inline-tools-2026-09-15` beta you have two choices. You can offer the corrected text under a new name, say `lookup_order_v2`; adding a tool has an append-only form, `tool_addition`. Or you can keep sending the original bytes of `lookup_order` for the life of each open conversation and accept the stale definition there.